# Troubleshooting: unexpected cache charges with 5-minute and 1-hour TTLs

These entries cover prompt caching in the Claude Messages API when requests involve both the default 5-minute TTL and `"ttl": "1h"`. They use the API's three billing positions, all token counts: `A` is the last cache hit, `B` the last 1-hour `cache_control` block after `A`, and `C` the last `cache_control` block. Reads cover `A`, 1-hour writes cover `(B - A)`, and 5-minute writes cover `(C - B)`.

**Part of the prefix was cached, yet it was billed as a 1-hour write.** Look at how the existing entry was written. A hit on an entry stored with a 5-minute TTL is disregarded when a later 1-hour block misses. Suppose the only hit is a 5-minute entry at token 8,000 and a 1-hour breakpoint at token 12,000 misses. Then `A` is 0 and `B` is 12,000, giving 12,000 tokens of 1-hour write.

**I added `"ttl": "1h"`, but the entry lasted only 5 more minutes.** Reading an entry that was cached with a 5-minute TTL restarts its 5-minute lifetime. This holds even when the reading request now asks for 1 hour.

**A 1-hour breakpoint missed, but no writes were billed.** This is expected when the final 5-minute breakpoint hits. `A`, `B` and `C` all fall at that hit, both differences are zero, and the full cached prefix counts as a read.

**Both kinds of write appeared with no reads.** None of the breakpoints hit, so `A` is zero. Tokens up to `B` are 1-hour writes and those between `B` and `C` are 5-minute writes. The response itemizes them under `usage.cache_creation` as `ephemeral_1h_input_tokens` and `ephemeral_5m_input_tokens`.